**MCP transports and newly added patterns**

Transports in the Model Context Protocol (MCP) handle the framing and delivery of messages, and they carry new message patterns without changes. The 2026-07-28 specification gives the reason: patterns, the ways a client and server compose messages into interactions, are expressed entirely in terms of JSON-RPC requests, responses, and notifications.